"312 mismatches" is a number that leaves a person at a plant with no action to take. The same result becomes usable once it is explained, for instance by saying that 298 of those unmatched rows come from one export covering three days that the other export lacks, which tells the reader to re-run tomorrow. This example supports the principle that a bare count is not a finding, set out in the mismatch-classes reference for the `data-consolidate` skill of Anthropic's Claude for Manufacturing plugin.